For a crossword-clue generator, a hobbyist wrote twenty lines of Python that parse a command-line flag, fall back to a text file, and pass the Claude credential down through every function. She also retypes the credential whenever she tries something from the terminal.

Claude Platform already has a standard pickup point. Both the SDK and the CLI read a Developer API key (the secret created in the Claude Console) from an environment variable named `ANTHROPIC_API_KEY`. With that variable set, the Python client is built with no key argument at all:

```python
client = Anthropic()  # reads ANTHROPIC_API_KEY
```

Her flag parsing and file fallback can go, and the CLI takes the same value. If the key is scoped to the organization rather than to one workspace, each Claude API request must still name a workspace in the `anthropic-workspace-id` header.